**Q: Forecasting sign-ups here. Can I count everyone who adds our connector as someone who'll be offered one-click registration?**

No, that would overstate your reach. In Sign in with Claude (beta), connector sign-up happens through a dialog box in Claude that offers "Continue with Claude" when a person adds your connector. Some people never see that dialog box. Members of Claude Enterprise organizations are one example, and people using the Claude mobile apps are another. If much of your audience is on a phone or in an Enterprise organization, leave them out of the estimate for this path. Also, nobody sees the dialog box for your listing until you ask Anthropic to turn it on.